**Who does what when Claude sends a list of invocations**

Collecting several tool results in one exchange divides the work between Claude and the application. The application begins by supplying a schema that announces that multiple other tools can be run in parallel. Claude responds by passing a list of invocations to that one tool, skipping direct calls to the individual tools. Application code then works through the list, runs every call, and hands the combined results back to Claude. The Claude Academy course "Claude with Google Cloud's Vertex AI" calls the tool at the center of this flow the batch tool.